A dependency under GPL, AGPL, non-commercial terms, custom terms or an unclear license must be flagged for review in the pull request when an entry is added to anthropics/claude-code-playground. The licenses expected are permissive ones like MIT, Apache-2.0, BSD or ISC. They are recorded in the README's Dependencies table, which covers each runtime and build dependency or reads "None". Both requirements form one item of the repository's pre-flight checklist, `_template/PREFLIGHT.md`.